Gabriel maintains an older MCP client that signs itself up with each new authorization server at runtime. His team is starting a second client and plans to copy that code.

The old code uses Dynamic Client Registration (DCR), which is deprecated as of MCP protocol version `2026-07-28`. New implementations should use Client ID Metadata Documents (CIMD) instead, where the client's `client_id` is an HTTPS URL that hosts a JSON description of the client. The second client should therefore be built on CIMD.

The existing client doesn't have to drop DCR completely. It can fall back to DCR before it asks the user for a client ID and secret, under two conditions: the authorization server doesn't support CIMD, and it allows clients to register at runtime through its `registration_endpoint`. Gabriel keeps DCR in the old client for that case only.